An estimator at a small job shop has no CAD connection and types a part's features straight from the print. He reaches the field that reports whether the model document was contaminated and wonders what to enter when there is no model.

In the geometry estimate contract of the claude-for-manufacturing plugin (repository anthropics/claude-plugins-official), that field is `document_integrity.result`. It is a required enum with four values: `clean`, `foreign_geometry`, `not_checked` and `not_applicable`. The last is allowed only where no CAD document was opened, meaning a `hand_entered` estimate or a STEP file read as text. His case qualifies, so he enters `not_applicable`.

He also fills in `detail`, which is required whenever `result` is not `clean`. It says what was found, or why the check could not be made. An estimate with an opened Fusion document cannot use `not_applicable`.